The Claude 4 Invite Sweepstakes Official Rules were the document holding the complete details of the Claude 4 Invite Contest. They covered the eligibility requirements and the rules of play. The contest itself was a referral drawing in which existing Claude users could win four months of the Max plan by inviting friends and family to try Claude 4.